The marketing lead at a craft brewery asks why one can label came back describing a stout as "citrusy." The developer behind the label-copy tool has been saving prompts and replies to a text file by hand, then matching them to traces by timestamp.

With the Anthropic Python SDK, content can be recorded in the OpenTelemetry spans themselves (a span is the trace entry for an operation). The request goes in the client's `open_telemetry` dict as `"traces": {"content_mode": "content"}`. The same dict can name a specific tracer provider under `tracer_provider`:

```python
from anthropic import Anthropic
from opentelemetry.sdk.trace import TracerProvider
from opentelemetry.sdk.trace.export import ConsoleSpanExporter, SimpleSpanProcessor

provider = TracerProvider()
provider.add_span_processor(SimpleSpanProcessor(ConsoleSpanExporter()))

client = Anthropic(
    open_telemetry={"tracer_provider": provider, "traces": {"content_mode": "content"}}
)
```

Note the nesting: `content_mode` sits inside `traces`, not at the top level of the dict. Label requests made through this client use `provider` and record content.